**Test plan: the function that processes a beta Claude reply (Anthropic C# SDK)**

The function under test receives a `BetaMessage` from `client.Beta.Messages.Create`, sent with the beta compaction feature enabled. Its `Content` is an `IReadOnlyList<BetaContentBlock>`, and each element is an 18-variant discriminated union that a `TryPick*` method narrows to one variant.

```csharp
foreach (BetaContentBlock block in resp.Content)
{
    if (block.TryPickToolUse(out BetaToolUseBlock? tu))
    {
        int quantity = tu.Input["quantity"].GetInt32();
        string item = tu.Input["item"].GetString()!;
        Console.WriteLine($"{quantity} x {item}");
    }
    else if (block.TryPickCompaction(out BetaCompactionBlock? compaction))
    {
        Console.WriteLine($"compacted: {compaction.Content is not null}");
    }
}

if (resp.ContextManagement is { } ctx)
{
    foreach (var edit in ctx.AppliedEdits)
        Console.WriteLine($"cleared {edit.ClearedInputTokens} tokens");
}
```

| Case | Input | Expected result |
|---|---|---|
| A | A tool-use block with an integer `quantity` and a string `item` | Both values are printed. |
| B | A compaction block with null `Content` | The output is `compacted: False`, since null signals failed compaction. |
| C | A compaction block with non-null `Content` | The output is `compacted: True`, and none of the content appears. |
| D | A null `resp.ContextManagement` | The second loop is skipped. |
| E | Two entries in `AppliedEdits` | Two `ClearedInputTokens` lines are printed. |

Case A exists because `tu.Input` is an `IReadOnlyDictionary<string, JsonElement>`, so arguments are looked up by key and extracted with a `JsonElement` method instead of being read as typed properties. Case C guards against disclosure, because compaction content can hold secrets and must never be shown or logged. Cases B to E together cover both reporting locations: compaction is a block within `resp.Content`, whereas context-edit metadata lives on the separate nullable field.